**Where do I put my Anthropic API key when listing deployment runs on Claude Platform on AWS?**

You leave it out. On Claude Platform on AWS, a curl request to the beta List Deployment Runs endpoint (Managed Agents) authenticates with AWS SigV4, AWS's request signing scheme, using AWS credentials. Three options handle it: `--aws-sigv4` turns on signing, `--user` supplies the access key ID and secret access key joined by a colon, and the `x-amz-security-token` header carries the session token.

```bash
curl https://aws-external-anthropic.$AWS_REGION.api.aws/v1/deployment_runs \
    -H 'anthropic-version: 2026-10-21' \
    -H 'anthropic-beta: managed-agents-2026-04-01' \
    --aws-sigv4 "aws:amz:$AWS_REGION:aws-external-anthropic" \
    --user "$AWS_ACCESS_KEY_ID:$AWS_SECRET_ACCESS_KEY" \
    -H "x-amz-security-token: $AWS_SESSION_TOKEN" \
    -H "anthropic-workspace-id: $ANTHROPIC_AWS_WORKSPACE_ID"
```

No `Authorization: Bearer` header with an Anthropic key appears in this command.